**`available_tools_limit_exceeded`**

`available_tools_limit_exceeded` is the `error.details.error_code` on a 400 error from the Claude Messages API, relevant to requests that define tools in system messages under the `inline-tools-2026-09-15` beta. Exceeding any one of these limits triggers it:

- More than 10,000 deferred tools (declared with `defer_loading: true`) are available after any message.
- More than 10,000 tools defined after the first user message are available after any message.
- Definitions sent after the first user message and still available after any message total more than 4 MB (4,194,304 bytes).
- The rendered tool text is larger than 4 MB (4,194,304 bytes).